`/draft-offer` is a skill in the Human Resources plugin for Claude Cowork. It drafts the offer letter, including comp details and terms. The skill arrives already structured to draft negotiation guidance for the hiring manager as well as the letter, and it is meant as a starting point for a team's offer workflow.